Priya is building an internal viewer that displays Claude session transcripts, and some rows come back blank. Her workaround is to print "error" for every empty message, which tells her colleagues nothing.

The explanation is already in the data. In the Compliance API's Retrieve local session messages endpoint (`GET /v1/compliance/apps/sessions/local/{local_session_id}/messages`), each message has a `provenance` field describing where its content came from. When `provenance.type` is `content_unavailable`, `content` is empty and a `reason` string says why. The documented values are `not_captured`, `client_aborted`, `cmek_key_revoked`, `retention_elapsed`, `oversize` and `not_yet_available`. Callers should tolerate unrecognized values, so Priya's Python code needs a fallback:

```python
KNOWN = {"not_captured", "client_aborted", "cmek_key_revoked",
         "retention_elapsed", "oversize", "not_yet_available"}

prov = message["provenance"]
if prov and prov["type"] == "content_unavailable":
    reason = prov["reason"]
    label = reason if reason in KNOWN else f"unavailable ({reason})"
```